# How to bulk-add values to a project tag key with the Claude Admin API

A tag key is the name part of a project tag, and it can have a list of values that get set on Claude projects. These steps load many values onto one list. The endpoints are in beta (header `ce-project-tags-2026-10-09`), and all paths follow `https://api.anthropic.com/v1/organizations/apps`.

1. **List the tag keys first.** Call List Project Tag Keys, `GET /project_tag_keys`, at the start of every run. End the run if it returns a `404` error.

2. **Look at the target key.** Get Project Tag Key is `GET /project_tag_keys/{project_tag_key_id}`, and List Project Tag Values is `GET /project_tag_keys/{project_tag_key_id}/values`.

3. **Validate your input.** Each value needs between 1 and 256 characters. `North America, East` is valid, because inner spaces and commas are permitted. Reject values with whitespace at either end, and values that begin with `anthropic:` in upper, lower or mixed case. Also reject tabs, line breaks, other control characters, and invisible characters like zero-width spaces or the joiners in combined emoji.

4. **Add the values one by one.** Add Project Tag Value is `POST /project_tag_keys/{project_tag_key_id}/values`, and one request adds one value. Loading 500 values takes 500 requests, all counted toward your organization's Admin API rate limit, so plan the pace around it.

5. **Know what gets recorded.** Each request that changes something writes one activity to the organization's Compliance API Activity Feed. Added values appear with `type` `claude_project_tag_key_values_updated`. If you go on to set or remove tags on projects, those changes use `claude_project_tags_updated`. A request that returned `503` yet made its change might have left no activity, so the feed's count can be lower than the number of changes.